**Q: If the recorded legacy outputs aren't available during `modernize-transform`, the comparison tests just get skipped and the run still counts as passing, right?**

That is the outcome the command forbids. In the code-modernization plugin for Claude Code, `modernize-transform` requires a comparison test to "fail, never skip" when its legacy oracle or fixture is missing. The oracle is the reference for the old system's behavior that the new code is checked against, and a fixture is saved test data such as a recorded output. A skipped comparison has checked nothing, so a suite that is green only through skips does not count as green. If the oracle was unreachable, Claude is told to fix that problem and not to report the suite as passing.